Two script problems appear among the sandbox gotchas that Anthropic's `build-mcp-app` skill lists for MCP app widgets. When the widget displays but its JavaScript never runs, blocked inline event handlers are the cause, so HTML should never contain `onclick="..."` and listeners go through `addEventListener`. When `eval` or `new Function` throws an error, the iframe's script-src restriction is responsible. Both should be dropped, with data parsed through `JSON.parse`:

```js
const data = JSON.parse(content[0].text);
```